**Our company routes all traffic through a proxy that inspects TLS. Do I have to do anything special for Claude Code to trust it?**

Install the proxy's root certificate in your operating system's trust store. Out of the box, Claude Code trusts two sources of Certificate Authority (CA) certificates at once: the Mozilla CA set bundled with Claude Code, and the certificate store of the operating system. Since the OS store is already one of the defaults, it is the place where a TLS-inspection proxy's root certificate belongs. This assumes that you have left the default in place. If someone has set `CLAUDE_CODE_CERT_STORE=bundled`, Claude Code trusts only the Mozilla set, and a certificate that lives only in the OS store won't count.